**Live previews in four steps (Claude Managed Agents, Go SDK, beta)**

Live previews show an agent message's text as it arrives. The pieces are called deltas, and the Go SDK assembles them. First, open the event stream with `EventDeltas` set to `"agent.message"`. Second, declare an accumulator. Third, pass every event to `Accumulate`. Fourth, on each `event_delta`, read the text so far with `AgentMessageText`.

```go
// stream opened with:
// EventDeltas: []anthropic.BetaManagedAgentsDeltaType{"agent.message"}
var acc anthropic.BetaManagedAgentsEventAccumulator
for stream.Next() {
    event := stream.Current()
    acc.Accumulate(event)
    // on an event_delta: acc.AgentMessageText(event.EventID)
}
```